**True or false: five claims about Claude Academy enrollment sync**

These claims concern the Admin API endpoint that lists enrollments, meaning one member's record in one Claude Academy course. It is open to Claude Enterprise organizations that don't have HIPAA readiness enabled.

**"We can add `read:academy` to the Admin key we already have."** False. The scope can't be added to an existing key. The primary owner has to create an Enterprise Admin API key with that scope in claude.ai, and it reads only the organization where it was made.

**"A read scope is harmless, so the key can sit in the repository."** False. Anyone holding it can read members' email addresses and course records. It belongs in a secrets manager, and Anthropic's samples pick it up from `ANTHROPIC_API_KEY`.

**"Later runs don't have to reread everything."** True. Pass the largest `updated_at` read so far, as in this Python call on an `anthropic.Anthropic()` client:

```python
client.organization.academy.enrollments.list(
    updated_at_gte="2026-10-08T18:04:10.250000Z",
    order_by="updated_at",
    order="asc",
    limit=1000,
)
```

**"The filtered result is exactly the set of changes."** False. It can include enrollments that didn't change. It never reports one that leaves the list, as happens when a member leaves the organization or deletes their Claude Academy data. It might skip one when the member rejoins or when a course title or email address changes.

**"A changed enrollment can be matched with the copy we stored."** True. The `id` (`ID` in C# and Go, `id()` in Java) survives changes, so look the record up by that value.